A greeting card personalizer written in Go emails its content team whenever the agent declines. One decline sent three emails, and another sent none.

Claude Managed Agents (beta) sessions with async tools report a refusal on idle events, in `stop_details`. The field is `StopDetails` in Go and C#, and `stopDetails` in Java and PHP. Two reasons behave differently:

* **`requires_action`**, used when a call waits on you: reports the refusal even when it gave no category or explanation.
* **`end_turn`**, possible when no script is open: reports it only if the refusal gave a category or an explanation.

The second rule can explain the missing email. The duplicates come from repetition, because later idle events can repeat the report until the next model request. The Go handler shouldn't count each one as a new refusal.